OpenTelemetry export sends Claude Code and Cowork data to an organization's own monitoring tools. It remains available when a Claude Enterprise organization applies the HIPAA configuration, the setting that brings local Claude Code and Cowork sessions under Anthropic's Business Associate Agreement (BAA). The BAA does not cover the export, and the organization is responsible for the data it exports. Cowork events include session content by default, and that content can be left out.